Priya runs IT for an architecture firm. She has registered an OAuth app with a document vendor and copied its client ID, but when she opens the server's entry in the Enterprise Admin Console she finds nowhere to paste it.

The fields are hidden because of a menu setting. In the console (claude.ai → **Organization settings** → **Connectors** under **Desktop 3P**), each remote entry under **Managed MCP servers** has an **OAuth** menu. Claude Desktop's OAuth fields, including **Client ID**, **Client secret**, **Authorization server**, **Scope** and **Tenant ID**, appear only when that menu is set to **Bring your own client**.

Priya picks **Bring your own client** and enters in **Client ID** the ID of the client she registered at the identity provider, which is the OAuth service that the server's vendor runs.